**Does one recursive schema rule out programmatic calling for the whole request?**

*One of my tools has a self-referencing `$ref` that I can't change. Must I give up calling the other tools from code?*

No. On the Claude API, a tool whose `input_schema` has a reference cycle can't be enabled for programmatic tool calling, the feature where Claude invokes tools from code under code execution version `code_execution_20260120` or later. You can keep that one tool direct-only. Either omit its `allowed_callers` field, or set it explicitly:

```json
"allowed_callers": ["direct"]
```

The recursive schema is accepted for direct calls, and the remaining tools in the same request can go on using programmatic calling.